A Claude artifact starts out private to the person who created it, whether it was made in a chat, from a template, or in Claude Code. Nothing about it is shared until that creator shares it. The sharing settings for an artifact are changed in Claude on the web or in Claude Desktop. Claude for iOS and Claude for Android can't change them.